`role-duration-seconds` fixes the lifetime of the temporary AWS credentials in a Claude Security GitHub Actions job on Amazon Bedrock. The credentials remain valid for that whole period even when the job ends sooner, and a scan that runs longer fails. For that reason, anyone changing the job's `timeout-minutes` should match `role-duration-seconds` to the new value and keep the IAM role's maximum session duration at least as long.